The Claude Managed Agents APIs are among the Claude API endpoints where the `anthropic-workspace-id` response header can be read. That header gives the ID of the workspace that a request's credential resolved to, and the accessors that read it from a Messages API response read it from other endpoints as well. On the response that creates a session, it shows which workspace the session belongs to.